"The Example API did not respond within 30 seconds. Try again, or narrow the query." is the message that the sample MCP (Model Context Protocol) server in Anthropic's mcp-builder skill, written for TypeScript SDK v2, throws when its upstream `fetch` times out. The rewording applies to timeouts only; any other failure caught around `fetch` goes out again as it arrived, through `throw error`. The server recognizes the timeout case by testing the error's class and name:

```typescript
error instanceof DOMException && error.name === "TimeoutError"
```